**`"disabled"` has a replacement on Claude Sonnet 5.5**

`"disabled"` gives way to the thinking type `"between_tools"` on Claude Sonnet 5.5. That type does not accept `block_binding`, and a Claude API request carrying both gets a 400. The consequence is that `drop_block`, the mode that discards replayed `thinking` blocks whose preceding conversation changed, is not available there. Two approaches remain for a harness: keep the history append-only, or remove the thinking blocks from the edited turn and every turn after it.